**Worked example: a Release build of an x64 Zoom Windows Meeting SDK app**

Suppose a developer is preparing an x64 app for release and follows the deployment guide in the Zoom plugin, part of Anthropic's knowledge-work-plugins repository on GitHub. That guide is based on Zoom Windows Meeting SDK v6.7.2.26830.

She begins in the Visual Studio project properties. Include Directories, under Configuration Properties → VC++ Directories, gets the SDK's header folder, `...\h`. Library Directories, in the same place, gets the link library folder, `...\lib`. Output Directory, under Configuration Properties → General, gets `...\bin`. She enters her chosen `.exe` location at Linker → General → Output File. Because this is a Release build, she sets C/C++ → Debug Information Format to `None`.

Next she decides how users will get the Microsoft Visual C++ (VC++) runtime. Requiring them to install the Microsoft Visual C++ 2019 Redistributable is a permitted alternative, but the guide says that bundling the DLLs gives more control and ensures compatibility, so she bundles them. For x64 she removes the `bin/aomhost` directory.

Her build then signs every file in the package, and the app fails with Error 105035. That error comes from re-signing protected SDK files, which cannot take new digital signatures. She changes the signing step so that it skips `CptControl.exe`, `CptHost.exe`, `CptInstall.exe`, `CptService.exe`, `CptShare.dll`, `zzhost.dll`, `zzplugin.dll` and `aomhost64.exe`, and she packages the app again with the unmodified copies of those files.